**Effort defaults and "ultrathink" in Claude Code 2.1.68**

Claude Code 2.1.68, a release of Anthropic's agentic coding tool, made Opus 4.6 default to medium effort for Max and Team subscribers. The changelog says medium effort works well for most tasks and calls it "the sweet spot between speed and thoroughness." Subscribers can change the setting anytime with the `/model` command. That release also re-introduced the "ultrathink" keyword, which enables high effort for the next turn.